A data-cleaning tool for survey researchers ran for months on Claude Managed Agents through the Claude API. After a port to Amazon Bedrock, where Claude Managed Agents is in beta, some jobs stop partway and sit idle. The client code has never dealt with approvals.

Different defaults can explain the stall. On the Claude API, calls to the agent toolset (the built-in tools) don't wait for approval by default, so a client written for it might have no code for calls that wait. On Amazon Bedrock, the toolset's default permission policy is `auto`, under which a call can wait, or `always_ask` where `auto` isn't available, under which every call waits. A waiting session has no time limit.

The ported client needs to respond to each confirmation request, sending each confirmation in its own request, or else interrupt the session.